**Using `status: "failed"` correctly**

`status: "failed"` marks a `tool_result` block on the Claude Messages API as ended with an error, the same meaning as `is_error: true`. Its `content` follows the same rule too: it must be text and can't be empty. A block that has `status` must not have `is_error`, whatever either value is, and `is_error: false` counts.

```json
{ "type": "tool_result", "tool_use_id": "toolu_01", "status": "failed", "content": "The build stopped: missing dependency." }
```

In batch processing, `status` isn't allowed on a `tool_result` block.